**Q: I assumed the last arm of the preserved-thinking experiment turns `drop_block` off, since the bugs are fixed by then. Correct?**

That's a misreading: `drop_block` stays on. In the three-arm protocol for a Claude API preserved-thinking migration (relevant on models like Claude Sonnet 5.5 and Claude Fable 5.1), Arm 2 and Arm 3 both run with `drop_block`, the setting that drops thinking blocks invalidated by edits to earlier turns instead of failing the request. What changes between them is the harness. Arm 2 runs it before your migration fixes, and Arm 3 runs it after. Each yields a drop count, giving you a before and an after. For both arms, set `drop_block` in the eval runner's configuration and never in production code.